A junior associate is proofreading a meeting packet and finds bracketed text beginning with "CAIS" after several statements, plus a web address. He asks a colleague what the pieces mean.

Documents produced by the Claude for Financial Advisors plugin mark material cited to CAIS in a fixed form:

```
[CAIS citation <citation_id>: <document>, page <pages>]
```

The bracket holds the citation's ID, the cited document and its pages. The web address is the CAISey session link:

```
https://members.caisgroup.com/caisey/<session ID>
```

The session ID is the last part of that link, and the link belongs to the thread the citation came from. Both IDs matter when an advisor asks to see a cited page, because Claude takes the citation ID from the bracket and the session ID from the link.